**Q: How rigid is the `/claude-api build-eval` process? Our setup is unusual and I'm worried it follows a fixed script.**

Only two points are fixed. The workflow always needs your sign-off on the inputs, meaning the examples your Claude app will be tested on, and on the grading method, meaning how each output will be judged. Each sign-off is a literal pause: the assistant states what it proposes, asks for approval, and waits for a clear yes before building on it. Everything else is guidance that adapts freely to your situation, so an unusual setup can be accommodated. The runner, for instance, can be a Python script, a CLI, a pytest suite or whatever matches your stack.